`advisor-tool-2026-03-01` is the beta header for the advisor tool, which Anthropic launched in beta on the Claude API on April 9, 2026. Requests had to include the header to use the tool. The tool paired two models: a faster executor model that produced most of the tokens, and a higher-intelligence advisor model that gave strategic guidance mid-generation. Long-horizon agentic workloads got close to advisor-solo quality, the quality of the advisor model working alone, while the bulk of token generation happened at executor-model rates.